**Server-side fallback and mixed model rates**

Server-side fallback prices work attempt by attempt. The feature, a beta in which the Claude API retries a refused request on another model, costs nothing extra to use, and each billed attempt is charged at the prices of the model that ran it. One request can therefore involve two price lists. If the first model declines partway through its output and a fallback model then answers, the first attempt is billed at the first model's rates and the second attempt at the fallback model's rates.